**Data Zone** is one of two values for the **Region scope** setting of a Claude deployment in Microsoft Foundry, the other being **Global**. Selecting **Data Zone** produces a US Data Zone Standard deployment, and that deployment type keeps inference within the United States. The value is an option only for deployments hosted on Azure, so a deployment hosted on Anthropic uses **Global**.